CA certificate registration is a precondition for traffic on an MCP tunnel on Claude Platform, a research preview that connects a workspace to private Model Context Protocol servers. Anthropic does not connect to a tunnel until a CA certificate is registered. As a result, payloads are always encrypted when they cross Cloudflare's network, which provides the tunnel transport.